To express JSON such as `{ "a": [1, 2], "b": [3, 4] }` in the Anthropic Java SDK, write it with ordinary Java collections: maps for objects and lists for arrays, nested as deeply as needed. Strings, numbers, booleans and `null` convert the same way. One static method handles all of these cases, `from(...)` on `com.anthropic.core.JsonValue`.

```java
// { "a": [1, 2], "b": [3, 4] }
JsonValue nested = JsonValue.from(Map.of("a", List.of(1, 2), "b", List.of(3, 4)));

// ["Hello", "World"]
JsonValue array = JsonValue.from(List.of("Hello", "World"));
```